**A bug that was fixed in spring is back**

A rollback at Nadia's travel agency restored an old file, and with it an injection flaw her team had patched months ago. She watches the original, closed entry, expecting it to flip back to open, and it doesn't.

She is looking in the wrong place. In Claude Security, in beta on Enterprise plans, a fixed issue that comes back and is found by a later scan normally shows up as a new open finding. The earlier finding stays marked fixed. It changes only if someone reopens it manually or from the project's chat with Claude. Nadia should look among the project's open findings for the new entry. If she wants the earlier one active again, she reopens it herself or asks for that in the project's chat.